Hours estimated from a drawing are labelled as library defaults in Claude for Manufacturing until a plant supplies its own machining speeds. The plant can give surface speed in SFM and chip load in inches per tooth for each material and tool class, or name its Fusion tool library. A rough number from an estimator is accepted only as `assumed` and is never treated as plant data. Anthropic's onboarding interview collects these values under cutting data.